**Why a history-trimming harness seems fine right after an upgrade**

A harness that rewrites earlier messages may switch from Claude Opus 5 to Claude Fable 5.1 and see no trouble at first. The switch needs no code, and the inherited Claude Opus 5 thinking blocks survive edits placed before them. Trouble can start once Claude Fable 5.1 has produced turns of its own, since only those turns can break when the history ahead of them changes. The inherited blocks are immune because they lack the thing that Claude Fable 5.1 would compare against: a conversation record.